Gamma, known as an AI-powered presentation platform, expanded into websites as its next step. At the time of Anthropic's customer story, the team had recently released a feature, powered by Claude, that lets people use AI to create a website and publish it on their chosen domain. The story also noted that Gamma had recently raised a Series A funding round led by Accel Partners.